**The `"manual"` trigger type for deployment runs**

`"manual"` is a value of `BetaManagedAgentsTriggerType`, the type in the Claude API beta that says what triggered a Managed Agents deployment run. It means that the run was started manually by creating a session directly against the deployment.

```
BetaManagedAgentsTriggerType = "schedule" or "manual"
```

This sets it apart from the only other value, `"schedule"`, which applies when the deployment's cron schedule fired the run.